The Claude bash tool relies on the application to limit output size. The Claude API does not truncate tool results, and it rejects a request that is oversized. Large command output should be shortened before it is returned to Claude in a `tool_result` block, as in this Python helper:

```python
def truncate_output(output, max_lines=100):
    lines = output.split("\n")
    if len(lines) > max_lines:
        truncated = "\n".join(lines[:max_lines])
        return f"{truncated}\n\n... Output truncated ({len(lines)} total lines) ..."
    return output
```